Gareth is taking a municipal library's Claude prototype into daily use. It has two parts. One produces catalogue blurbs for new books and must behave consistently every day. The other helps librarians chase unusual patron questions, where nobody knows in advance which sources will matter.

The two parts call for different patterns. Workflows, which are predefined series of calls to Claude, give the predictability and reliability that most production applications need, so the blurb generator becomes a workflow with fixed steps. Agents, in which Claude is given basic tools and plans how to use them, provide flexibility for scenarios where the exact solution path can't be predetermined. The patron question helper fits that description, so Gareth builds it as an agent with a catalogue search tool, knowing that agents have a lower successful task completion rate than workflows.